Priya administers her university's Claude organization and notices that staff with no Claude account are getting answers from Claude in Slack. The university uses Slack Enterprise Grid, and only the research workspace is paired with Claude Tag, the product that runs `@Claude` in Slack.

This is the default. When one workspace in a Grid is paired with its `workspace_` code, two groups can use Claude under Priya's organization. Members of the paired workspace can use it in channels that belong to that workspace alone, with or without a Claude account, and that includes people who also belong to other workspaces in the Grid. People from unpaired workspaces can reach Claude in a channel shared with the paired workspace, under certain conditions. To limit Claude to people in her Claude organization, Priya has to restrict who can use Claude.